**Is `http_client` constructor-only?**

*A coworker says the HTTP client in the Anthropic Python SDK is fixed once you call `Anthropic(...)`, so a request that needs another proxy needs a whole new setup. True?*

Your coworker is mistaken. Besides the constructor, the SDK lets you customize the HTTP client per request through `with_options()`:

```python
from anthropic import Anthropic, DefaultHttpxClient

client = Anthropic()
client.with_options(http_client=DefaultHttpxClient(...))
```

Replace the `...` with your settings, such as `proxy="http://my.test.proxy.example.com"`. The usual rules for `http_client` still hold. The value has to be an `httpx2` client, since the SDK uses that fork of `httpx` and raises a `TypeError` for a client from the `httpx` package. `DefaultHttpxClient` is preferable to a raw `httpx2.Client` because it preserves defaults such as timeouts and connection limits.